Oak National Academy makes every one of its resources free to use and to adapt for pupils, as its Claude connector listing states under the heading "Oak is completely free to use". A licence condition still applies. Oak content is licensed under the Open Government Licence v3.0, and it requires attribution to Oak.